**Q: Can I put our full handbook in an MCP App, with breadcrumbs so people can click through sections from inside Claude?**

That design combines patterns that Anthropic's MCP App guidelines tell you to avoid. An MCP App is an interactive interface inside a Claude conversation, and long-form or static content that is better suited to external viewing doesn't belong in one. Deep navigation is also discouraged, which covers drill-ins, breadcrumbs, and multiple views. A third pattern to stay away from is a complex multi-step workflow that exceeds the scope of the display mode, meaning the placement in which the app appears: inline, side panel, or full screen. Aim instead for a task that the user can finish inside the conversation.